The `dcf-model` skill in Anthropic's financial-services repository marks the cells of its WACC (weighted average cost of capital) sheet template by their role. Three values are linked from the DCF (discounted cash flow) sheet: the tax rate, the current stock price and shares outstanding. Hardcoded inputs, among them the risk-free rate, beta, total debt and cash, are labeled as yellow inputs. Cost of equity and after-tax cost of debt are labeled as calculated blue cells. The final weighted average cost of capital is a green output.